Tool changes made earlier in a Claude API conversation can revert when you clean out old history. Suppose you kept the messages before one summary because an async tool call was unfinished, and threshold compaction (beta) later summarizes again. If the new summary exists and nothing was running at that point, everything ahead of this newer `compaction` block can go. Deleting it also cancels the effect of each `tool_addition` and `tool_removal` block those messages held.